An event host named Lena wants her app's own interface, a live name tag built in HTML, to sit on top of her video in Zoom. A static picture will not do. The Zoom Apps SDK Layers API handles this with `drawWebView`, which positions the app's OSR (Off-Screen Rendering) webview within the Layers canvas, as documented in the partner-built Zoom plugin in Anthropic's knowledge-work-plugins repository:

```typescript
drawWebView(options: DrawWebViewOptions): Promise<GeneralMessageResponse>
```

The `x` and `y` options give the position in the OSR target area and default to `0`. The `width` and `height` options give the size in that area and default to the full rendering width and height. All four are `PixelValue`, meaning `"Npx"`, `"N%"` or a raw number. The `zIndex` option sets stacking order and defaults to `1`. Her developer sets explicit dimensions to keep the name tag smaller than the whole frame.